Samir teaches an evening course on automation, and a student asks which mouse button gets pressed when a request calls for two or three quick presses, and where the press lands if no position is given. The computer toolset of the Claude Messages API has five such actions:

- `left_click` clicks the left mouse button.
- `right_click` clicks the right mouse button.
- `middle_click` clicks the middle mouse button.
- `double_click` double-clicks the left mouse button.
- `triple_click` triple-clicks the left mouse button.

The repeated clicks, then, always use the left button. All five follow one rule for location: each acts at the specified (x, y) pixel coordinate, or at the current cursor position if `coordinate` is omitted. Their inputs are named after them, for example `ComputerRightClickInput` and `ComputerTripleClickInput`.